Calling Claude through Amazon Bedrock's `InvokeModel` API means using the `bedrock-runtime` endpoint. In the Anthropic Go SDK, that path has two choices, one taking a context and one taking a config value:

```go
bedrock.WithLoadDefaultConfig(ctx)
bedrock.WithConfig(cfg)
```

A project on the `bedrock-mantle` endpoint goes another way, with SSE (server-sent events) streaming through `bedrock.NewMantleClient`. Whichever endpoint applies, the package to import is `github.com/anthropics/anthropic-sdk-go/v2/bedrock`.